`claude-opus-5-6`, the model ID for Claude Opus 5.6, calls for `max_tokens` of at least 16,000 when threshold compaction (beta) is enabled on the Messages API. The feature summarizes older context at a token threshold, this model's summaries are long, and `max_tokens` caps them. At the `xhigh` or `max` effort level the minimum rises to 64,000, with streaming. In Python SDK arguments:

```python
model="claude-opus-5-6",
max_tokens=16000,
```